Three of four off-season plugins at a ski resort vanished when the developer ran a removal script. The fourth, a lift-status helper, keeps answering `400` however often the request is repeated.

The difference lies in where each plugin lives. In the Plugins API for Claude Enterprise organizations, every plugin belongs to a marketplace, and `DELETE /v1/organizations/plugins/{plugin_id}` (scope `write:plugins`) depends on the marketplace's kind. Any plugin in a `manual` marketplace can be deleted this way, permanently. A plugin in a marketplace that is synchronized from Git returns `400`.

The lift-status helper comes from a Git repository, so retrying does not help. The developer has two ways to get rid of it: remove the plugin from the repository, or remove the marketplace in claude.ai. The script can read a plugin's `marketplace_id` and look the marketplace up with `GET /v1/organizations/plugin_marketplaces/{marketplace_id}`.